A financial analyst asked Claude in Excel to plot quarterly revenue, read the proposed script, and declined it. He was curious whether a record of the code was kept in the add-in's diagnostics.

Claude for M365 puts a small flag on its diagnostic traces. For Office.js scripts that Claude asks to run in the Excel add-in's chat, including some that the user then declines, the trace says whether the script's text contains `.charts`.

A second set of details covers failed tool calls in any of the add-ins. Where the error reports them, the trace gives the Office API's error code, taken from a fixed list or recorded as `other`, and says whether the error came from a chart object.

These fields hold only those fixed values. They never contain the script the analyst declined or the text of an error.